A classifier hierarchy for Claude ticket routing, in which intents form a tree with classifiers at every level, comes with one main benefit and one main cost. The benefit is that each parent path can have a different prompt, so classification is more targeted and context-specific, which can improve accuracy and bring more nuanced handling of requests. The cost is that multiple classifiers can increase latency. For this approach, Anthropic recommends the fastest model, Haiku.